# Decision guide: authenticating self-hosted Claude Managed Agents to Microsoft Foundry

A self-hosted Claude Managed Agents server can send its model calls to Microsoft Foundry with either of two credential types. Both use the same block in the server's settings file:

```yaml
inference:
  provider: foundry
  foundry:
    resource: my-resource
```

Take the `resource` value from the first part of the Foundry hostname, `<resource>.services.ai.azure.com`. The credential itself comes from the server's environment.

**If you have a Foundry API key,** set `ANTHROPIC_FOUNDRY_API_KEY`.

- In the Docker Compose stack, pass the variable to the server.
- On Kubernetes, store it in the `cma-server-upstream` Secret. That Secret goes by another name when the server values file contains `earlierNames: true`.

**If you prefer Microsoft Entra ID,** leave `ANTHROPIC_FOUNDRY_API_KEY` unset. The server then obtains a token for one of three identity types:

| Identity | Setup |
| --- | --- |
| Service principal | Set `AZURE_TENANT_ID`, `AZURE_CLIENT_ID`, and `AZURE_CLIENT_SECRET` |
| Workload identity on Azure Kubernetes Service | Create a service account with the workload identity annotation named in the chart's `values.yaml`, set `server.serviceAccountName` to its name, and set `server.azureWorkloadIdentity` to `true` |
| Managed identity | The server gets a token for it |

Whichever identity you pick needs an Azure role on the Foundry resource that allows calls to its model deployments.

The install type narrows the Entra ID options. Because the Kubernetes server chart passes no Azure variables, workload identity is the Entra ID route on Azure Kubernetes Service.